Platform availability of the Claude Files API has two exclusions: Amazon Bedrock and Google Vertex AI. The Files API lets a developer upload a file once and reference it by `file_id` in Messages API content blocks, and neither of those two cloud platforms offers it. An application that reaches Claude through Bedrock or Vertex AI cannot be designed around `file_id` references.